**Troubleshooting: a Files API upload in Rust does not compile**

*Applies to the Anthropic Rust SDK when uploading files for the Claude API.*

**The compiler cannot find `Upload`, `DocumentBlockParam` or `ContentBlockParam`.** These types live in two places. `Upload`, the value that describes a file to send, comes from the crate root. The two block types, which form the content of a message, come from the messages types module:

```rust
use anthropic::Upload;
use anthropic::types::messages::{ContentBlockParam, DocumentBlockParam};
```

**`content_type()` is rejected right after `Upload::from_path(...)`.** Building an upload from a path is asynchronous and can fail, so the call has to be awaited and its error handled before anything is chained onto it. Put `.await?` between the two calls:

```rust
let upload = Upload::from_path("invoice.pdf").await?.content_type("application/pdf");
let file = client.files().upload(upload).await?;
```

**There is no path to pass, because the data is already in a buffer.** `from_path` is for files on disk. For content held in memory, switch to `Upload::from_bytes(bytes, "invoice.pdf")`. Its arguments are the bytes and a filename, and it is followed by the same `content_type()` call.

**The document block does not fit in a list beside a text block.** `DocumentBlockParam::from_file_id(&file.id)` points at the uploaded document, using the ID on the `file` value that `client.files().upload(...)` returned. It needs `.into()` to join a list of content blocks:

```rust
let question = MessageParam::user([
    DocumentBlockParam::from_file_id(&file.id).into(),
    ContentBlockParam::text("What is the total on this invoice?"),
]);
```

Only the document block carries `.into()` here. The text block made by `ContentBlockParam::text` goes into the list as it is.